**Q: Can I hand Claude Code a file straight away instead of waiting for it to go and read it? And is there a size cap?**

Put `@` in front of the path:

```text
Explain the logic in @src/utils/auth.js
```

Claude Code includes that file's content in the conversation directly, with no wait for Claude to read it. There are two limits. The content has to fit the token limit of the Read tool (Claude Code's tool for reading files), which is 25,000 tokens by default. In addition, a text file larger than 256KB isn't included. Setting `CLAUDE_CODE_DISABLE_FILE_MENTIONS` to `1` (Claude Code v2.1.299 or later) turns this inclusion off.